A fund controller sees that a valuation review has flagged several portfolio companies. She wants those names passed on to the firm's reconciliation agent, and she asks an integration engineer how one agent hands work to the other.

The Valuation Reviewer managed-agent template in Anthropic's anthropics/financial-services repository documents this handoff. To feed flagged portfolio companies, which the README calls portcos, into GL Reconciler, the instruction is to emit a `handoff_request` for `gl-reconciler`. The script `scripts/orchestrate.py` routes it.

The engineer therefore has three names to keep straight. `handoff_request` is what gets emitted, `gl-reconciler` is the target it is emitted for, and `scripts/orchestrate.py` is the piece of the repository that does the routing. The README for `managed-agent-cookbooks/valuation-reviewer` lists this under "Security & handoffs."